**How to move from an annual Claude Pro plan to Claude Max**

Switching from annual Pro to Max changes both what you pay and how often you pay it. These steps help you predict what happens to the value left on your Pro plan.

1. **Note the new price and cycle.** Max is $100 per month on the web, and it is currently sold as a monthly subscription only. Mobile prices may differ by app platform, and prices and plans are subject to change at Anthropic's discretion.

2. **Compare your remaining Pro balance with the Max price.** When the balance left on your annual Pro plan is greater than your Max price, you receive a credit to your account for the remaining balance. Anthropic applies that credit to future subscription costs.

3. **Check your billing address before buying.** The credit depends on purchasing Max with the same billing address as your previous subscription.

4. **Take the slower route if the address has changed.** Cancel your Pro subscription, wait for its end date, and only then sign up for Max with the new billing address.

5. **Expect different handling on Google Play.** If you subscribed through Google Play, the upgrade charges you the full price of the new plan. The unused value of your old plan turns into extra days on the new one, which pushes your renewal date a few days past a full month.